Hana's greenhouse controller asks Claude Opus 4.5 to read sensors and adjust vents through tools. Claude reasons once at the start of its turn, then makes call after call with no reasoning about each reading. She has been restarting the conversation after every result to force a fresh look.

What she wants is interleaving: thinking between tool calls. With extended thinking (deprecated; thinking type `"enabled"` and `budget_tokens`), it happens only when the request carries the `interleaved-thinking-2025-05-14` beta.

The beta turns on interleaving for Claude Opus 4.5, Claude Haiku 4.5, Claude Sonnet 4.5, Claude Opus 4.1, Claude Opus 4, and Claude Sonnet 4. Claude Sonnet 4.6 interleaves with it as well, but that use is deprecated, so if Hana moves to Sonnet 4.6 she should switch to adaptive thinking.